Prior claim frequency is a fraud indicator in the made-up Acme Insurance manual that the desk_agent eval (anthropics/claude-cookbooks) gives its desk assistant. Under step 9.9 it counts this policyholder's ledger rows whose status is "paid" and whose loss date falls in the 36 months ending on the current date of loss. Two things stay out of the count: claims closed without payment, and the claim now being settled.